**Will my script hang forever if the server asks a question while mcpdo is running non-interactively?**

No. When the experimental `mcpdo` client from the MCP Inspector package runs with `--format json`, or without a TTY, it doesn't prompt. If the MCP server raises an elicitation (a question asked mid-call), the command returns `elicitationPending` along with an `elicitationId`. The call itself stays parked on `mcpdod`, the local background daemon that holds `mcpdo` connections. Your script, an agent or a person can then answer it from any shell by passing that ID:

```bash
mcpdo elicitation/respond <elicitationId> approved:=true
```

Answer it reasonably soon. A parked elicitation is cancelled after 10 minutes, and other calls on that connection are refused until it is answered.